Claude Code can be used with a Team or Enterprise plan, and organizations on those plans configure and deploy it for their members. Claude Code Usage Analytics lets administrators track adoption and usage across the organization. For training, Claude Academy offers Claude Code in Action, a self-paced course on Claude Code workflows.